"Can I start it and go to lunch?" asks a marketing coordinator whose company uses Claude on an Enterprise plan. She has asked Claude to gather competitor announcements from the web and organize them, and she assumes the built-in protections make checking on it unnecessary.

She is using Cowork, and Cowork users should monitor Claude for suspicious actions. Anthropic has put safety measures in place, among them model training and content classifiers, yet the chance of a prompt injection attack is still above zero on Team and Enterprise plans. Prompt injection means that content Claude encounters tries to give it instructions of its own, and Cowork's agentic nature and internet access create unique risks.

In practice, she keeps an eye on what Claude does during the task and compares it with what she asked for. If she sees suspicious behavior, she reports it immediately.